Automated patch deployment and reboots are recommended by Anthropic in "Preparing your security program for AI-accelerated offense," on the condition that the risk of an automated update causing an outage is acceptable. Anthropic's reasoning is that "Manual approval steps add delay, and delay is now the primary risk." The company also notes that most cloud and OS vendors already ship patch automation, and that enabling it is often a simple configuration change.